A shared design note for a car-wash chain's services says, "Build one Google credentials object and hand it to the Claude client." The TypeScript and Ruby teams finish quickly. The Go team can't find a place to put it.

For Claude Models on Google Cloud (Anthropic managed), the Claude API reached through a Google Cloud project, the Go SDK has no option for a Google credentials object. It can take an `oauth2.TokenSource` as `TokenSource`, or fall back to Application Default Credentials.

The other SDKs accept the object when the client is created. The name is `credentials` in Python, `googleAuth` in TypeScript, `google_credentials` in Ruby, `googleCredentials` in PHP, `.googleCredentials()` in Java, `GoogleCloudClientOptions.GoogleCredential` in C#, and `.auth(credentials)` in Rust. The client checks for a token provider first, so the credentials object is used only when no token provider is passed.